Clicking a text field, typing into it and capturing the screen may reach your agent loop as three separate requests within one assistant turn. Iterate over every `tool_use` block and branch on its `name`, which in this example would read `left_click`, `type` and `screenshot` (other members include `zoom`). Each block is tagged like this:

```json
"toolset_name": "computer"
```

That tag marks calls from the computer toolset, `computer_toolset_20260801`, the current request shape for computer use on the Claude API.